**Tool order and the prefix check**

The preserved-thinking prefix check on the Claude API, which tests whether content before a replayed `thinking` block has changed, does not fail when tools are reordered. Sending the same tools in a different sequence on a later request leaves earlier thinking valid on models that run the check, such as Claude Fable 5.1. What the check does catch is a change to a tool's name, description or `input_schema`, or the addition or removal of a plain tool.